Managing a phone agent from Claude involves three groups of tools. Testing uses `generate_test_scenarios` and `create_test_scenario`. Knowledge bases are built with `create_knowledge_base` and filled with `add_knowledge_document`. The agent itself is handled by `create_agent`, `duplicate_agent`, `get_agent`, `deploy_agent`, `discard_agent_draft` and `delete_agent`. All ten appear in the tool list of the ThunderPhone connector, listed in the Claude marketplace.